# Code Style and Quality Checks in Claude Cookbooks

Code in the Claude Cookbooks repository (anthropics/claude-cookbooks) follows a short style definition in the repository's CLAUDE.md file. Ruff is the formatter, the line length is 100 characters, and quotes are double quotes. Notebooks get relaxed treatment under several lint rules, each identified by a code: E402 for imports in the middle of a file, F811 for redefinitions, and N803 and N806 for variable naming.

Five `make` targets cover daily development:

```bash
make format        # Format code with ruff
make lint          # Run linting
make check         # Run format-check + lint
make fix           # Auto-fix issues + format
make test          # Run pytest
```

A contributor can also call the tools directly through `uv`:

```bash
uv run ruff format .           # Format
uv run ruff check .            # Lint
uv run ruff check --fix .      # Auto-fix
uv run pre-commit run --all-files
```

Among these commands, `make check` has a fixed place in the workflow: CLAUDE.md says to run it before committing. It combines a format check with linting, whereas `make fix` auto-fixes issues and formats the code. The repository's pre-commit hooks validate two things, formatting and notebook structure.

Three further rules concern the content of notebooks. Each notebook deals with one concept. Outputs stay in the notebook, which is intentional because they serve as demonstration. Finally, the author tests that the notebook runs from top to bottom without errors.